Chained outcomes in Claude Managed Agents (beta) are rubric-graded goals run one after another in the same session, and the session retains its history across them. Reaching a terminal result (`satisfied`, `max_iterations_reached`, `failed` or `interrupted`) does not use the session up. From there the client can continue conversationally with `user.message` or set another goal with `user.define_outcome`.